**I'm new to running an LLM gateway for Claude Code. What does my 400 error have to say so that Claude Code drops a beta value the upstream refuses?**

The message of the `400` has to name the rejected `anthropic-beta` value, and either of two forms works. One is the API's own `Unexpected value(s)` sentence that lists the value for the `anthropic-beta` header, which you get by forwarding the upstream's error body unmodified. The other is a token: `capability_rejected: beta_header:` followed by the value, useful if your gateway rewrites errors. With either form in place, the gateway needs no change, and Claude Code retries once without the value, provided the retry covers it. Most covered values need Claude Code v2.1.314 or later.